**Why Claude Tag's Slack permissions fall out of date**

Claude Tag puts Claude in a Slack workspace through the Claude Slack app, and that app can only use the permissions the workspace has approved. An approval covers the permission set the app had at that moment. When Claude later needs a permission that wasn't part of the app back then, the older install lacks it. This gap explains most Slack app permission errors in Claude Tag.

Two lists are easy to confuse. The *requested* permissions are what the Claude app asks for, and Slack's **Manage apps** page shows that list. The *granted* permissions are what your workspace has agreed to. A permission that appears on **Manage apps** is therefore not proof of approval, because the grant itself takes place on Slack's consent screen.

Slack has its own wording for the gap: **Unapproved permissions requested**. It signals that the Claude app's requested permissions have changed since the workspace approved it, and that Slack wants a fresh approval for the additions. The consent screen itemizes every permission being added, so an admin can review exactly what is being granted. That approval applies only to the Claude app already installed in the workspace.

The remedy for this class of error is a re-approval. A Slack workspace admin opens Claude for Slack (claude.com/claude-for-slack) and approves the app again, which grants the current permission set. Nothing else changes, and existing settings carry over. The admin should leave the current app in place instead of uninstalling it first, since the new install goes on top of the existing one.